**To gauge what a plugin version can do, should I look at `components` or `reach`?**

Use `reach`. In the Claude Enterprise Plugins API, `components` does not list monitors, LSP servers, workflows, or settings that the plugin applies to the member's app. `reach`, the single value that summarizes how far a version reaches on members' machines and beyond, counts everything the version declares, including those four. A plugin that ships only a script in a root `workflows/` folder, for example, can show an empty `components` list and still be `privileged`. An empty list can even accompany `remote` if something else the version declares makes it so, so never infer `contained` from it.